A developer of a real-estate listing chatbot logs why prompt cache misses occur. The first draft reads the miss reason directly from every response, without checking whether one is there.

Cache diagnostics on the Claude API, which compares a request with the previous one, calls for three branches in the Python SDK. Here `r2` is the response to a request that passed the earlier response's `id` as `previous_message_id` in `diagnostics`:

```python
diagnostics = r2.diagnostics
if diagnostics is None:
    print("No divergence detected.")
elif diagnostics.cache_miss_reason is None:
    print("Comparison still pending.")
else:
    print(f"cache_miss_reason: {diagnostics.cache_miss_reason.type}")
```

On such a turn, `None` for the whole field means that no divergence was detected. A `None` value for `cache_miss_reason` means the comparison had not finished, which can occur when the response starts very quickly, so the result is inconclusive and the next turn should be checked. Otherwise, `cache_miss_reason.type` holds the reason.